An empty trace view after you call the Claude API has three possible explanations worth ruling out. The request's `traceparent` header may have its sampled flag off, and such requests produce no API span at all. Export for the workspace may have begun moments ago, in which case allow up to a minute for spans to show up. Or the workspace may not be exporting anywhere, because OpenTelemetry spans are sent only when it is covered by an enabled destination, the OTLP endpoint you register.